# Predict the result: reading an annotated Java tool class

The Anthropic Java SDK derives a tool's JSON schema, the description of its parameters that goes to Claude, from a class passed to `addTool()` on the builder of the beta `MessageCreateParams`. Study this class, then answer before reading the solutions.

```java
@JsonTypeName("find_train")
@JsonClassDescription("Look up the next train when the user asks about departures")
static class TrainScheduleLookup {

    @JsonPropertyDescription("The station to depart from, e.g. Union Station")
    public String origin;

    @JsonProperty
    private String line;

    @JsonIgnore
    public String lastResult;
}
```

**1. What is the tool called?** `find_train`. `@JsonTypeName` overrides the default name. Without it, the SDK would take the class's simple name and convert it to snake case, giving `train_schedule_lookup`.

**2. Is `line` a parameter?** Yes. The field is `private`, but `@JsonProperty` includes a field or getter method that is not `public` in the generated schema.

**3. Is `lastResult` a parameter?** No. `@JsonIgnore` works in the opposite direction: it keeps a `public` field or getter method out of the schema.

**4. Which text says when to use the tool?** The string in `@JsonClassDescription`. This annotation belongs on the class, and it details when and how the tool should be used.

**5. Which text describes a single parameter?** The string in `@JsonPropertyDescription`, which sits on `origin` and gives that parameter its detailed description. The `line` parameter has no such annotation.